To look up a stand-in record, or placeholder, in the Compliance API's daily Security posture check, you need either one field or two. The control is enough in three decision-table cases: an attestation that was most likely cleared (row 15), a `control_failed` attestation absent from your store (row 11), and an accepted-risk activity whose entry has a `null` `attestation` and a `status` of `passed`, `matches_profile`, or `exceeds_baseline` (row 9). Add `attested_at` to the control when the response holds an attestation that no stored activity matches; that is the row 10 placeholder.